To prevent cascading failures, the coding agent in Anthropic's AWS re:Invent 2025 demo is instructed to reason with the Think tool before it tries to solve any problem at all. The prompt argues that time spent this way counts as an investment and should not be seen as overhead. This rule is named "Think First, Act Second", and it serves as the core principle of `prompts/DEBUGGING_GUIDE.md`, the Debugging Guide for Autonomous Development in anthropics/riv2025-long-horizon-coding-agent-demo, a repository that is now archived.